Copying a short example into his inventory app's Model Context Protocol (MCP) client, Omar builds a `tools/call` and its follow-up exactly as printed. A colleague reviewing the code notices that neither message identifies the client, its capabilities or the protocol version.

Under the MCP 2026-07-28 specification, every request MUST include the required `_meta` fields, the request metadata. Its keys include:

- `io.modelcontextprotocol/protocolVersion`
- `io.modelcontextprotocol/clientInfo`
- `io.modelcontextprotocol/clientCapabilities`

The specification's request examples for Multi Round-Trip Requests (MRTR), the pattern where a server asks for more input and the client retries, leave `_meta` out only for brevity. The rule covers both halves of such an exchange: the initial request and the retry that carries the gathered input. Omar needs to attach the required `_meta` fields wherever his client builds a request, so that the retry gets them too.